Grace leads the help desk at a construction firm and is about to announce that Claude can no longer make any email disappear. One of the firm's mail folders is emptied automatically by a retention policy, and some project managers have linked Claude to other services that handle mail.

Her announcement would promise too much. Disabling `mail.delete` in the Claude for Outlook manifest makes the add-in refuse moves to Deleted Items or Junk Email, and refuse deletions through the Microsoft 365 connector from inside the add-in. Two gaps apply to her firm. Connectors other than the Microsoft 365 connector keep working tools for deleting mail. Claude can also still file mail, including into a folder that a retention policy later empties.

The Microsoft 365 connector used outside the add-in, such as in Claude on the web or Claude Desktop, is likewise not covered.